**Q: My respx mocks stopped intercepting requests under pytest after I moved to `anthropic` v1 for Python. What's the cleanest fix?**

`respx` and `pytest-httpx` patch `httpx`, but v1 of the Anthropic Python SDK sends requests through `httpx2`, a fork of it. Calling `httpx2.alias_httpx()` makes `import httpx` resolve to `httpx2`, and it has to run before those libraries and your test modules are imported. The least intrusive way to get that ordering is an early pytest plugin. Create the plugin module:

```python
# tests/_alias_httpx.py
import httpx2

httpx2.alias_httpx()
```

Then tell pytest to load it:

```toml
# pyproject.toml
[tool.pytest.ini_options]
addopts = "-p tests._alias_httpx"
pythonpath = ["."]
```

Timing matters here, because `alias_httpx()` raises a `RuntimeError` if `httpx` has already been imported when it runs.